**A wildcard that didn't work, and a block that did too much**

Two administrators compare notes on Claude Desktop on third-party (3P). One added `mcp__*` to `disabledBuiltinTools`, expecting Claude to stop keeping notes about users, and Claude kept saving them. The other never meant to touch that feature, yet it went dark on devices after an update.

Both cases follow from which entries count. Memory, Claude's Markdown notes about a user, turns off only for `mcp__memory` or `mcp__memory__*`. A wider pattern such as `mcp__*` doesn't turn it off, so the first administrator needs one of those two exact entries, which work in version 19.9903.0 or later.

Each of the two entries also blocks an MCP server named `memory`. The second administrator had added one earlier to block such a server, and for that reason memory turned off when devices updated.